# Rollout questions: sharing an MCP server with staff in the Claude app

**Why can't staff use the server that developers run locally in Claude Code?**
The Claude app on the web or on a phone cannot start an MCP server on anyone's computer. Other people get access once the server runs over HTTP, has sign-in, and is hosted at a public HTTPS URL such as `https://rooms.example.com/mcp`.

**In what order does the work happen?**
There are four steps: add sign-in, make the server accept requests over the network, deploy it to a hosting service, and enter its URL in the Claude app.

**Is sign-in optional?**
It can be skipped only if all the server's tools are safe for anyone to use. Otherwise it belongs in place before hosting, since a server without it lets anyone who has the URL call its tools, such as booking rooms.

**What must the hosting service do?**
It has to handle HTTPS and pass every request along to the MCP server's port. For a server built with the MCP Python SDK, the default port is 8000, and that number has to be set in the service's settings. The SDK's deployment guide covers the remaining settings.

**Who enters the URL?**
That depends on the plan. The general route is the Claude app's Plugins page: select Add, then Add custom connector, and enter the URL. "Custom connector" is what the app calls an MCP server added by URL. Team and Enterprise plans work differently: an Owner of the organization enters the URL under Connectors in the organization settings.

**What does each staff member do after an Owner adds it?**
They connect to the server once from their own list of connectors and sign in. From then on, they can ask Claude in a chat to book a room.